# Walkthrough: a bug report's path through a Claude project

This traces one message through Projects in Claude Code, a public beta on Pro, Max, Ultra, Team, and Enterprise plans. It assumes default behavior and a cloud thread, meaning a task that Claude runs as a cloud session.

**Arrival.** You paste a bug report into the project conversation, the place where all work enters, whether as single tasks, batches, updates, or passing thoughts. Claude routes the message, and a thread does the work and reports back.

**Routing.** A bug fix is new work, so Claude either starts a thread or hands it to one already working in that area, and tells you which. Had you asked a quick question, the answer would usually have come in the conversation. Had you added an unrelated task to the same message, it would have become its own thread.

**Branch and pull request.** The thread makes its code changes on a new branch started from the repository's default branch. It opens a pull request when you ask, and for a bug fix or another concrete change it can open one without being asked.

**Follow-through.** With the pull request open, the thread watches it with auto-fix enabled, even if auto-fix is off for your other cloud sessions. A CI failure leads to a pushed fix, and review comments get addressed. When checks pass and the pull request is ready for you, the thread posts a reply.

**Reading the outcome.** Click the thread's entry in the conversation to open it, because the full results remain inside the thread. Files it produced are also listed in the project's **Context** tab.